**Restricting a managed machine to approved API providers**

Claude Code can be deployed through Anthropic directly or through a cloud provider, and an administrator may want a managed machine to use only some of those options. That restriction is available in Claude Code v2.1.285 or later. It is applied through endpoint-managed settings, where the administrator lists the permitted API providers, such as `"bedrock"` for Amazon Bedrock, under the `allowedProviders` key.